"It only costs a little more per request, so why not use the best model for everything?" A product owner at an online retailer asks this about a simple task that tags incoming product reviews, and she expects thousands of them.

Anthropic's guide "Building effective AI agents" warns against that reasoning. Sending a simple task through a premium model is wasteful, and at scale it is also slower and more expensive. The gap that looks small on one request compounds quickly once a system handles hundreds or thousands of them. The guide describes a spectrum that runs from models optimized for the most complex reasoning down to models built for high-volume, straightforward work, so each use case can be matched to the level of capability it needs. Review tagging belongs at the high-volume end, where a lighter and faster model fits.